A public web page often mixes its real content with navigation, and an LLM reading it as context needs the content. One way to get that content as clean Markdown, with headings, tables, tab panels and code blocks carrying language hints all retained while navigation is left out, is to hand the page's URL to Page2AI, a plugin in the Claude marketplace.